A cap of ~3-4 rounds per model limits prompt editing in an eval-driven cost-reduction search for a Claude-powered app. A round is one pass of changing the prompt and measuring it on the eval. The limit follows from where the gains appear: wins come in rounds 1-2. The count applies per model, not to the search as a whole. Editing can also end under a separate condition, when two consecutive variants fail to beat the incumbent (the current best) beyond the noise band.